Before heading to the gym, Imani clones a client's repository and wants to direct Claude Code in it from her phone. The command she runs stops and asks her a question she didn't see in her usual projects.

She has met the workspace trust check of Claude Code Remote Control, the feature that connects the Claude mobile app or claude.ai/code to a session on her machine. In a directory she hasn't trusted yet, `claude remote-control` prints what trusting it turns on and then asks, before it starts:

```text
Trust <directory>? [y/N]
```

She reads the printed explanation and answers `y`, which saves the choice for that directory. The one exception is her home directory: answering `y` there does not save the choice. The prompt also needs a terminal for standard input and output; without one, the command exits with a `Workspace not trusted` error.